A path to secure code, rather than a list of risks, is what one Claude Marketplace vendor says teams receive once Mythos has hunted for vulnerabilities in their application. The vendor writes custom recommendations that span the customer's first-party code as well as its open source dependencies. Chainguard describes this part of its product under the heading "Fixes written for your code."